Editors at a cookbook app keep using an old brand name when they draft copy with Claude. A developer proposes that the company's checking service quietly fix the name in each prompt on its way to the model.

Inference hooks can't do that. This Claude Enterprise feature sends each governed prompt to the organization's AI security server, and the server's verdict is either allow or deny. Rewriting or redacting a prompt is not supported. An allow verdict looks like this:

```json
{"action": "allow"}
```

The workable design is to deny and explain. The server puts its reason, such as the name to use instead, in the verdict's `deny_reason` field. The editor sees that reason in the blocked-by-policy message, followed by the standing message that administrators configure, and makes the change to the prompt personally.